The `ant auth status` subcommand is the Anthropic CLI's report on its own authentication state. Its output includes the credential source and profile that won credential resolution, the token's `expires` time, and the `Config dir` where profiles are kept. Treat it as information to read. The command reports status only, so its exit code shouldn't be used in scripts as a health check for Claude API access.